**How to set up and run the Aikido Security plugin for Claude Code**

The Aikido Security plugin checks new and modified code in a Claude Code session for security issues. These steps take it from installation to a first scan.

**1. Check the prerequisites.** The plugin has two requirements: Node.js 18 or later, and an Aikido API key.

**2. Get the API key.** Go to app.aikido.dev and open Settings → Integrations → IDE Plugins. The key is available there.

**3. Configure the plugin.** Once the plugin is installed, run its setup command in Claude Code with your key in place of the placeholder `your-api-key`:

```
/aikido:setup your-api-key
```

**4. Scan with the command.** After writing or editing code, run:

```
/aikido:scan
```

This command does more than report. It scans modified or new files for security issues, applies fixes, and re-scans until the code is clean.

**5. Or ask in ordinary words.** The slash command is not the only way to start a check. You can also make the request to Claude in natural language. A general request looks like this:

```
scan my code for security vulnerabilities
```

A request aimed at one kind of problem looks like this:

```
check for exposed secrets in the files I changed
```

Steps 1 to 3 prepare the plugin. Steps 4 and 5 are two alternative ways of asking for a scan once the API key is configured.